# Troubleshooting guide for `anthropic_beta_bedrock_memory`

This guide covers four situations that can arise with `anthropic_beta_bedrock_memory`, the Anthropic Terraform provider's resource for a text document at a path inside a memory store.

**An update fails with HTTP status 409.** Check whether the optional `precondition` attribute is set. It states a condition that the memory must meet for the update to apply, and a failed condition produces a 409. If the update should apply whatever the memory's state, omit `precondition`.

**The API no longer accepts a beta value.** The optional `betas` list adds values to the `anthropic-beta` header, on top of the provider's own `betas` and `managed-agents-2026-04-01`, which is always sent. Fix the list, then run:

```shell
terraform apply -refresh=false
```

A change limited to this list is an in-place update.

**A path may be invalid.** Test it against each rule:

- It begins with `/` and has between 1 and 20 segments, like `/projects/foo/notes.md`.
- None of the segments is empty, `.` or `..`.
- It contains no control characters, no format characters, and neither U+2028 nor U+2029 (the line and paragraph separators).
- It is in Unicode Normalization Form C and no longer than 1,024 bytes.

Letter case matters too, since paths are case-sensitive.

**The memory already exists outside Terraform.** Import it. The import ID is built from the memory store's ID, a slash and the memory's ID, not from the path:

```shell
terraform import anthropic_beta_bedrock_memory.example_beta_bedrock_memory '<memory_store_id>/<memory_id>'
```